**Sorting incoming requests in a Slack channel**

A channel that collects requests needs duplicates caught, known answers given, and the remainder sent to the right owner. Claude Tag can be asked to handle that triage through a channel rule. The opening words explicitly tell Claude to save it, which matters because Claude usually doesn't keep preferences mentioned in passing:

```text
remember for this channel: when someone tags you on a request, check whether it duplicates something already reported, answer it directly if the answer exists, and otherwise route it to the right owner with a one-line summary. Track recurring themes.
```